**company-profile.md in claude-for-legal**

`company-profile.md` is a company profile shared by the plugins in Anthropic's claude-for-legal repository. The commercial-legal plugin's cold-start-interview skill looks for it during setup. If the file is present, Claude is to read it, show a one-line confirmation, and skip the company questions once the user confirms. If it is missing, Claude asks those questions and writes the file from the template `references/company-profile-template.md` in the plugin root, so the other legal plugins can skip them.

```
~/.claude/plugins/config/claude-for-legal/company-profile.md
```